`thinking: {type: "between_tools"}` turns off up-front thinking on Claude Sonnet 5.5. It is the model's lowest thinking setting, and it is sent with the effort parameter at `high` or below.

```
thinking: {type: "between_tools"}
```

Claude Sonnet 5.5 otherwise runs with adaptive thinking on by default, meaning the model decides how much to think. The `"disabled"` thinking type is no alternative on this model, since it returns a 400 error.